**Worked example: one webinar, handled through the Livestorm plugin for Claude**

The Livestorm plugin in the Claude marketplace is for managing and analyzing webinars from Claude. Its listing says users can create and update events, register and segment participants, and monitor engagement. The listing's five example prompts are independent of one another, but they can be arranged in the order an organizer might need them.

1. **Set up the event.** The organizer types "Create a product demo event for next Wednesday with a morning and afternoon session". This request involves one event and two sessions. The plugin's listed tools treat these as separate objects. For events there are `livestorm_create_event`, `livestorm_get_event`, `livestorm_list_events` and `livestorm_delete_event`. For sessions there are `livestorm_create_event_session`, `livestorm_get_session`, `livestorm_list_event_sessions` and `livestorm_delete_session`.

2. **Register participants.** The listing's example handles a whole batch in one request: "Register these 50 signups for Thursday's product webinar".

3. **Check engagement the next day.** The prompt "Show me which registrants attended more than 30 minutes of yesterday's webinar and rank them by engagement" sets a time threshold and then asks for a ranking.

4. **Review the month.** "Pull attendance and registration numbers for last month's events so I can calculate the show-up rate" asks Claude for the two sets of numbers, and the user states an intention to do the calculation.

5. **Look at the team.** The remaining example concerns colleagues and not attendees: "List all team members with admin role across our Livestorm organization".